**Our fleet is pinned to various Claude Code versions. Which releases introduced the region overrides for the 5.5 models and Fable 5.2?**

These environment variables override the region for one model when Claude Code runs on Google Cloud's Agent Platform, and they arrived in four different releases:

- v2.1.280 added `VERTEX_REGION_CLAUDE_5_5_OPUS` for Claude Opus 5.5.
- v2.1.284 added `VERTEX_REGION_CLAUDE_5_5_SONNET` for Claude Sonnet 5.5.
- v2.1.293 added `VERTEX_REGION_CLAUDE_HAIKU_5_5` for Claude Haiku 5.5.
- v2.1.321 added `VERTEX_REGION_CLAUDE_FABLE_5_2` for Claude Fable 5.2.

The latest of the four is v2.1.321, so compare each machine's pinned version against the variable you plan to set.